**Worked example: a quarterly review deck from CRM data in Claude Slides**

An account manager needs a Q3 review for regional leadership. She uses Claude Slides, which builds a deck from a request in a conversation with Claude. The feature can also start from a document or from an earlier deck used as a pattern, but her numbers are in a connected tool.

**Choosing the look.** This deck needs a design system other than her default. Before sending anything, she selects it in the message box under + > Design system.

**Writing the request.** More context yields a better deck, so she states the purpose, the readers and where the information lives:

> "Pull Q3 revenue, new customers and churn for my accounts from our CRM and make a quarterly review deck for regional leadership. Keep it to one chart per slide."

**Getting charts.** Because she named the data and the tool that holds it, Claude draws each chart on its slide.

**Handling a gap.** One slide calls for a figure that is not in her material. Claude is designed to ask for such a figure or to leave a visible placeholder and mention it in its reply. Here it leaves a placeholder, and she supplies the number.

**Refreshing a chart.** The churn numbers in the CRM change before the meeting. A chart shows the data from when Claude built it, so the slide still carries the old values. She asks Claude to update the churn chart.

**Reviewing.** Before presenting, she looks at the places where Claude made an assumption and checks each figure against the CRM.